`ant auth login` signs the `ant` CLI, the Claude Platform's official command-line tool, into a Claude Console account:

```sh
ant auth login
```

Logging in is one of two basic ways to authenticate. The other is to take an API key from the Claude Console and place it in the `ANTHROPIC_API_KEY` environment variable. After either step, commands such as `ant messages create` can reach the Claude API.